**Before I submit a notebook to the Claude Cookbooks, what license does my work end up under?**

The MIT License. The Claude Cookbooks project is licensed under it, and the contributing guide for the anthropics/claude-cookbooks repository makes the same license apply to what you add. Its wording is: "By contributing, you agree that your contributions will be licensed under the same license as the project (MIT License)." The agreement comes from the act of contributing, so a notebook, a bug fix or a documentation change that you contribute to the repository falls under the MIT License along with the rest of the project.